Tracing Managed Agents requests from the Anthropic SDK with OpenTelemetry on Google Cloud depends on who manages the offering. The Google managed version of Claude Models on Google Cloud lists SDK tracing for the Messages API and nothing else. For spans covering the events that your code sends to a Managed Agents session, as well as Messages API calls, the supported choice is Claude Models on Google Cloud (Anthropic managed). Either offering works with all Claude models.